Docfarm, a Claude marketplace plugin that hosts documents as shareable links, includes a group of tools for editing and managing those documents. Its listing names these eight:

```
get_doc_html
patch_doc
patch_doc_batch
list_docs
rename_doc
duplicate_doc
delete_doc
update_doc_settings
```

They sit in the same tool list as Docfarm's tools for hosting, sharing, tracking and collaboration, and the listing says that edits made inside Claude push live updates instantly.